**My understanding is that the Airwallex plugin for Claude is only for finance tasks on an account and offers nothing to a developer writing an integration. Correct?**

That's mistaken. The Airwallex listing in the Claude marketplace describes a developer use alongside the account actions. It says that the plugin helps you build and debug your integration by connecting Airwallex's documentation to Claude, "allowing Claude to implement integration best practices." So the listing makes two claims: users can orchestrate actions across their Airwallex account in plain language, and developers can have Claude draw on Airwallex's documentation while building or debugging an integration.